Phase 4 (Search for Useful MCPs) of the cowork-plugin-customizer skill, in Anthropic's knowledge-work-plugins repository, begins after the customization items have been resolved. Its job is to connect MCPs for tools that were identified or changed. For each tool, Claude is told to:

1. Search the registry with `search_mcp_registry(keywords=[...])`, using category keywords from `references/mcp-servers.md`, or the specific tool name if it is already known.
2. If the tool is unconnected, call `suggest_connectors(directoryUuids=["chosen-uuid"])`, after which the user completes auth.
3. Update the plugin's MCP config file.